"Self-hosted Claude Managed Agents" names the arrangement in which a customer runs Claude Managed Agents on its own infrastructure. That infrastructure can be a cloud account or an on-premise data center. The customer hosts two things there: the service (the API, the agent loop, and the storage) and the sandboxes where an agent's tools run. The model is not part of what the customer hosts, since it runs at Anthropic or at a provider of the customer's choosing. Access is by request, and the request goes to the customer's Anthropic account team.